**A 400 that arrives one call earlier than expected**

An app on Claude Sonnet 5.5 re-renders its system prompt between turns and measures each request's size before sending it. The size measurement fails with a 400 about an invalid `signature` in a `thinking` block, and the message call has not been made yet. The cause is preserved thinking: earlier thinking blocks are bound to the prompt that produced them, and the Claude API verifies that binding while counting too. With `prefix_mismatch_behavior` at "error", `/v1/messages/count_tokens` gives the same rejection as `/v1/messages`, diagnosis header included if one is present.